A florist who runs wedding orders has written instructions that teach Claude how she builds a quote. She tries to upload the folder and gets the error "Invalid frontmatter."

The troubleshooting chapter of Anthropic's "The Complete Guide to Building Skills for Claude" traces this error to a YAML formatting issue. Frontmatter is the YAML block in a skill's SKILL.md file that holds fields such as `name` and `description`. The guide lists two common mistakes, missing `---` delimiters and unclosed quotes:

```yaml
# Wrong - missing delimiters
name: my-skill
description: Does things

# Wrong - unclosed quotes
name: my-skill
description: "Does things
```

The correct form places the fields between an opening `---` line and a closing `---` line:

```yaml
---
name: my-skill
description: Does things
---
```

She checks that both delimiter lines are present and that every quotation mark she opened is also closed, then uploads again.